Someone has added a public helper to the Anthropic SDK for Rust and wants people who hover over it in their editor to understand it at once. His draft comment opens with a sentence that runs on into the next lines and mentions another type in plain text.

The CLAUDE.md of anthropics/anthropic-sdk-rust describes how to write it. Public items have a doc comment whose first line stands alone, because an editor's hover shows that line first. A `# Errors` section names what can go wrong. References to other items are doc links written `` [`Type`] ``, so that rustdoc, Rust's documentation tool, checks them. He rewrites the first line as a complete summary, lists the failures under `# Errors`, and turns the plain type name into a bracketed link.